**Q: My MCP App already calls `applyHostStyleVariables` after connecting to Claude. How do I actually get those colors and fonts into my stylesheet? Is there some JS lookup I need?**

No lookup is needed. `applyHostStyleVariables(variables)`, a helper from `@modelcontextprotocol/ext-apps`, takes the `styles.variables` object that Claude sends in `hostContext` and writes each entry onto `:root` as a CSS custom property. From then on they behave like any custom property that you defined yourself, so your widget's CSS reads them with `var(--name)`:

```css
.card {
  border-radius: var(--border-radius-md, 8px);
}
```

The families Claude provides are `--color-background-*`, `--color-text-*`, `--color-border-*`, `--color-ring-*`, `--font-*`, `--border-radius-*` and `--border-width-*`. Add a fallback as the second argument to `var()`, like the `8px` above, so the widget remains readable outside a host.